What an agent learns about a customer's product setup in one session may be needed again in next week's session. Claude Managed Agents (beta) keeps such information in workspace-scoped storage that outlasts any single session. Timing matters: the storage must be listed in `resources[]` while the session is being created, since attaching it afterwards is not possible. This feature is the memory store, and its entry looks like this:

```
"resources": [{"type": "memory_store", "memory_store_id": "..."}]
```